A tutoring program wants the student to watch Claude's explanation appear, and it also needs the finished reply to add to the conversation history. A second Claude API request is unnecessary. In the Python SDK, the program prints the chunks with `for text in stream.text_stream:` and then, without leaving the `with` block opened by `client.messages.stream()`, calls `stream.get_final_message()`.

```python
messages = [{"role": "user", "content": "Why is the sky blue?"}]

with client.messages.stream(
    model="claude-opus-5-6",
    max_tokens=64000,
    messages=messages,
) as stream:
    for text in stream.text_stream:
        print(text, end="", flush=True)
    reply = stream.get_final_message()

messages.append({"role": "assistant", "content": reply.content})
```